**How to pick scopes for the Zoom Rooms background image library**

These steps follow the granular OAuth scopes reference in the oauth skill of the Zoom plugin for Claude, kept in the anthropics/knowledge-work-plugins repository. The reference assigns each Zoom API endpoint a granular scope, a permission string that names an action and a resource.

1. **Decide whether the call touches content or a folder.** Library content uses the resource `background_library_content`. Background Image Library Folders have their own resource, `background_library_folder`.

2. **Match the operation to an action.** Both resources use four separate actions. Getting or listing is `read`, adding is `write`, updating is `update` and deleting is `delete`.

3. **Look up the content scope.** Three endpoints share `zoom_rooms:read:background_library_content:admin`: getting library content, listing the library's contents and listing the default background image library contents. The three operations that change content each have a scope:

```
zoom_rooms:write:background_library_content:admin
zoom_rooms:update:background_library_content:admin
zoom_rooms:delete:background_library_content:admin
```

   The first is for adding content, the second for updating it and the third for deleting it.

4. **Look up the folder scope.** In order, these cover getting or listing folders, adding a folder, updating one and deleting one:

```
zoom_rooms:read:background_library_folder:admin
zoom_rooms:write:background_library_folder:admin
zoom_rooms:update:background_library_folder:admin
zoom_rooms:delete:background_library_folder:admin
```

5. **Collect one scope for each pairing of action and resource that the app uses.** An app that adds a folder, adds content and later deletes that content touches three scopes: folder `write`, content `write` and content `delete`. An app that performs every listed operation on both content and folders touches all eight.